**Todo lifecycle in the Claude Agent SDK**

The todo lifecycle has four stages in a session with the task-tracking tools. Claude adds an item as `pending` when it identifies a task, sets it to `in_progress` when it starts the work, and marks it completed when the task finishes successfully. An item that Claude no longer needs is deleted through a `TaskUpdate` call with `status: "deleted"`. The tools are available by default on Claude Opus 4.7, Claude Sonnet 4.6, Claude Haiku 4.5 and earlier models, and by opt-in on others.